**Quick one: after removing a Claude Enterprise member by API, do I release their paid seat separately?**

No extra step is needed. The Admin API's `DELETE /v1/organizations/users/{user_id}` removes the member and returns any purchased seat they occupied to the organization's pool. It requires an Enterprise Admin API key with `write:members`. In the Python SDK:

```python
import anthropic

client = anthropic.Anthropic()

removed_user = client.organization.users.remove("user_01AbCdEfGhIjKlMnOpQrSt")

print(f"id: {removed_user.id}")
```

The response is an object of type `user_deleted` that holds the member's `id`. Anyone with an administrative role (`owner`, `membership_admin` or `primary_owner`) can't be removed through this endpoint, and removals return 400 when your identity provider manages membership (SCIM).